**MIME types for MCP icons**

Icon MIME type support in the Model Context Protocol (MCP) specification 2026-07-28 has two levels, both applying to clients that support rendering icons. Such clients MUST support at least `image/png` and `image/jpeg` (and `image/jpg`), which are safe and universally compatible. They SHOULD also support `image/webp`, a modern and efficient format, and `image/svg+xml`, which is scalable but requires security precautions.